Two sister companies compare notes: a brewery whose Claude Platform organization has had a zero-retention arrangement with Anthropic for some time, and a bottling plant whose organization has none. Each runs an internal quality-log assistant, and each developer wonders how many forms to file and what they yield.

On Claude Platform, a single application in the Verification Portal covers Enterprise Frontier Safeguards (EFS, in beta) together with Enterprise Data Controls. A third item is conditional. For an organization that already has Legacy zero data retention (Legacy ZDR), the application also covers a data retention exemption for Covered Models, which are the models that require data retention; it lets supported Covered Models run under Legacy ZDR. The brewery's organization can therefore have all three covered. The plant's cannot have the exemption, which doesn't turn Legacy ZDR on.